Edge cases are where bare commands in a skill fail, according to Anthropic's Small Business plugin. An instruction with no reason, like "always check X," is obeyed to the letter even when the circumstances have shifted. Attaching the consequence, as in "check X, because Y happens otherwise," lets a slightly different situation be handled sensibly. That contrast is why `skill_authoring.md`, the reference for skills the plugin's build-agent skill creates, tells authors to state the reasoning behind their instructions.